**Q: Do context editing and prompt caching play nicely together on the Claude API?**

They pull in opposite directions. Prompt caching rewards a conversation that stays unchanged between requests. Context editing, which clears old tool uses or thinking, rewrites the cached conversation each time a clearing pass runs, and that rewrite means paying for a cache write. In the run measured for the Claude Platform docs, context editing cost more than it saved.

Treat it as a context-window tool: enable it when a long agent loop needs room to keep going, and don't count it as a savings lever. When you do use it, keep clears infrequent and large so the cache is disturbed as seldom as possible.